What a user tells Claude can carry into their next conversation right away, according to Anthropic. This works because the stored items Claude remembers are read and updated as the user talks, where previously a single summary was written once a day. Those items are the entries of Claude's Memory feature, each one filed under a category.